Once a pilot has validated the approach, attention moves toward results that leadership cares about and away from whether and how deeply employees use the tool. Numbers are reported alongside short case studies in which team leads illustrate real impact, and stakeholders hear updates on a steady schedule such as a quarterly business review. Anthropic recommends this emphasis on "is it paying off?" for measuring impact when an enterprise scales Claude Cowork, its product for delegating multi-step work to Claude.